Five login attempts per 15 minutes per IP, a 1-hour lifetime for JWT tokens, a 7-day lifetime for refresh tokens and an 8-character password minimum are the figures that one example prompt gives Claude Code for securing a user-management API. A password must also contain uppercase and lowercase letters, a number and a special character. Three further items carry no number: sanitizing input against XSS and SQL injection, configuring CORS for frontend integration, and logging requests for security auditing. These rules come from the sample REST API prompt in "Scaling agentic coding across your organization", a guide by Anthropic.